The 1-page written summary is one of the communication formats in Skill 8 (Integration and Synthesis) of the Bio-Research plugin's scientific-problem-selection skill. It totals about 250-300 words and could serve as an abstract or summary. Paragraph 1 gives the setting and problem in 2-3 sentences. Paragraph 2 presents the approach and its novelty in 3-4 sentences. Paragraph 3 explains why it will work, through risk mitigation and the researcher's advantage, in 2-3 sentences. Paragraph 4 covers impact and timeline in 2-3 sentences.